Knowing which tests pass, which fail and which have not been started tells Claude where a multi-session task stands. That information can be stored per test as an object with `id`, `name` and `status`, where `status` is `passing`, `failing` or `not_started`, and summarized with counts beside the array. The shortened sample below shows one test entry out of 200 in total. Anthropic's example of this structured state file is named `tests.json`.

```json
{"tests": [{"id": 1, "name": "authentication_flow", "status": "passing"}], "total": 200, "passing": 150, "failing": 25, "not_started": 25}
```